**Q: I'm adding a cache to my MCP client and planned to keep one entry per method name, so one slot for `resources/read`, one for `tools/list` and so on. Is that enough?**

No, the method name alone is too coarse. In the Model Context Protocol (MCP) specification, version 2026-07-28, a cached response is identified by the request method together with the request parameters that affect the result. For `resources/read`, that includes the `uri`. For paginated list requests, it includes the `cursor` that selects the page.

Clients MUST NOT serve a cached response for a request whose method or parameters differ from those of the request that produced it. With your design, reading a second resource could return the first one's contents. Two different `uri` values need two separate cache entries.